**We've always pulled project usage from one Claude Enterprise Analytics API endpoint, and the figures are sliding. Isn't that endpoint supposed to cover all projects?**

It covers one kind only. There are two endpoints:

- `/v1/organizations/analytics/apps/chat/projects` reports classic projects, each of which bundles chats.
- `/v1/organizations/analytics/projects` reports the new projects experience, where a project is a single ongoing conversation in which Claude coordinates related work and starts a thread for each task.

Usage in the new experience isn't added to classic figures, so those can fall as people adopt it. A project ID never shows up on both endpoints. For a full picture of your organization's project usage, call the two of them.